**How Claude Code obtains a Google Cloud access token from `sts.googleapis.com`**

A Google Cloud access token reaches Claude Code in the terminal in exchange for three values sent to Google at `sts.googleapis.com`. They are an ID token, the organization's **Workforce Identity audience**, and its **Workforce Identity billing project**, or the **GCP project ID** when no billing project is filled in. The ID token comes from the organization's identity provider, which is where Claude Code directs the authorization code and the refresh token. This flow is in-app Workforce Identity sign-in under Enterprise Admin Console settings, as it works in Claude Code 2.1.345 and later.